When a skill in the Claude for Manufacturing plugin needs a rate, blocking the line is the last resort, reached only if three earlier lookups find nothing. The skill starts with the `MFG_*` environment variable. Failing that, it takes a confirmed rate from the plant's rates file, and failing that, a placeholder from the same place, which it prices on and labels. This fixed sequence binds every skill that needs a rate and is defined in `secret-config.md`.